A failed Terraform apply can leave a scope with neither its old spend limit nor its new one, and that gap lasts until the next successful apply. It happens because some edits force a replacement in which the old limit is deleted first and the new one is created afterwards; the API refusing a new period is one way the creation can fail. In the Anthropic Terraform provider, the edits that trigger this are changes to `scope` or `period` on `anthropic_beta_spend_limit`, as neither can be updated in place.